**Q: Here's my worry with self-hosting Claude Code: two developers land on the same runner. Do they end up stepping on each other's work?**

Anthropic says their work stays isolated. In Claude Code self-hosted environments, which were announced in public beta on August 6, 2026, a runner is a long-lived process on the organization's infrastructure that picks up sessions and starts a Claude Code process for each one. A runner can serve more than one session, so two developers' sessions may share one. Each session runs in its own checkout, however, which keeps work isolated between developers and between accounts.